A staff accountant has just started an export that breaks rolled-up transactions back into their parts. To find it, she thinks of searching by the same report type that was used to start it, and the search comes back empty.

According to the tres-report-create skill in the TRES Finance plugin for Claude Code, a report should be found by filtering on `name`, not on `exportFormat`. The trigger passes the format in UPPER_CASE, such as `ROLLUP_BREAKDOWN`, but TRES stores it in lowercase, such as `rollup_breakdown`. An exact filter on the uppercase value therefore matches nothing. The skill calls the exact `exportName` the most reliable match and passes it to the `report` query:

```json
{ "name": "<the exportName from Step 1>", "ordering": "-created_at", "limit": 1 }
```

Step 1 is the export trigger, where that name was set.